If the Core Maintainers of the Model Context Protocol (MCP) turn down a proposed major change, the Specification Enhancement Proposal (SEP) that carried it is given the status Rejected. The label identifies who made the decision, namely the Core Maintainers. Other endings use other labels: withdrawal by the author is Withdrawn, replacement by a newer SEP is Superseded, and closure after 6 months without a sponsor is Dormant.